**Short unprompted replies from Claude Tag**

Claude Tag may post a short reply in a thread under a channel message that nobody tagged it in, when the channel uses the default **Respond automatically** option. Two conditions apply: Claude already has the answer, from the channel's history or from its memory, and the answer fits in one message. A reply of this kind carries the plain name **Claude**.